**Decision guide: Hosted on Anthropic or Hosted on Azure for Claude in Microsoft Foundry**

Microsoft Foundry offers Claude through two kinds of deployment, Hosted on Anthropic and Hosted on Azure, and the choice changes which features respond.

Pick Hosted on Anthropic if the application needs code execution, Agent Skills in the Messages API, programmatic tool calling or the Files API. All four are GA on Foundry, but a Hosted on Azure deployment returns a 400 for each. Amazon Bedrock and Vertex AI are no escape route, since they support none of the four. The Claude API and Claude Platform on AWS have them at GA.

Hosted on Azure can serve an application whose web access is satisfied by the basic tool versions. It provides `web_search_20250305` for web search and `web_fetch_20250910` for web fetch, and no other versions of either.

Some needs point away from Foundry altogether. Message Batches, the Models API and `inference_geo` (data residency) are GA only on the Claude API and Claude Platform on AWS, and the advisor tool is in beta on those two alone. Managed Agents is also missing from Foundry: its beta runs on the Claude API, Claude Platform on AWS and, with a different SDK client and fewer features, Amazon Bedrock.

Foundry does share two betas with the Claude API and Claude Platform on AWS that Bedrock and Vertex AI lack: the MCP connector and message threads (`message-threads-2026-08-12`). Combining a thread with server-side `fallbacks` is documented for the Claude API only.